Two routes lead to marketing drafts in the marketing plugin from Anthropic's anthropics/knowledge-work-plugins repository. A user can make an ordinary request to draft, write or create marketing content, or can run a slash command, whose argument hint, "<content type and topic>", indicates that the kind of content and its subject follow the command name. Either route triggers the same skill, draft-content, and the slash command carries that name:

```
/draft-content
```